**Q: Why does the sample Claude support chatbot begin its history with an assistant message saying "Understood" that Claude never generated?**

That message is half of a seed. The Python Streamlit app in Anthropic's customer support agent guide places the bot's task instructions in the first user turn and follows them with a hard-coded assistant acknowledgment:

```python
import streamlit as st
from chatbot import ChatBot
from config import TASK_SPECIFIC_INSTRUCTIONS

if "messages" not in st.session_state:
    st.session_state.messages = [
        {"role": "user", "content": TASK_SPECIFIC_INSTRUCTIONS},
        {"role": "assistant", "content": "Understood"},
    ]

chatbot = ChatBot(st.session_state)
```

The `if` check means seeding happens once, only when no `messages` list exists yet. `ChatBot`, the class that wraps the Anthropic SDK, then receives `st.session_state`. It appends later turns to that same list and sends the list to the Claude API, so the instructions lead every request.